**`/status` for finding a space in `OTEL_RESOURCE_ATTRIBUTES`**

`/status`, run in a Claude Code terminal session on a remote machine, shows which value in `OTEL_RESOURCE_ATTRIBUTES` has a space inside it. That matters for telemetry from Claude Desktop SSH sessions, because such a space can lead Claude Code to leave `host.name` off events and metric datapoints. Once the command identifies the value, take the space out. A space that the value needs is written as `%20`.